Getting 720p or 1080p in a Zoom meeting takes both full-screen mode and active speaker mode, and mobile is unsupported whichever of the two resolutions is wanted. These conditions belong to Group HD, a capability of Zoom Meetings and not of the SDK. They appear in the account requirements table of the HD video resolution guide shipped with the partner-built Zoom plugin for Claude.